**Planning memo: sorting a backlog of Claude reporting requests**

Our Claude Console organization already runs an integration on the legacy Usage and Cost API (`/v1/organizations/usage_report/messages` and `/v1/organizations/cost_report`, called with Admin API credentials). Six requests came in this quarter.

| Request | Where it fits |
| --- | --- |
| Daily token consumption trend | Common use case of the legacy API |
| Charging teams back by workspace | Common use case of the legacy API |
| Measuring prompt caching efficiency | Common use case of the legacy API |
| Alerts on spending thresholds | Common use case of the legacy API |
| CSV file for finance | Common use case of the legacy API |
| Claude Code cost per developer | Usage and Cost Analytics API (beta) |

The Claude Cookbook at https://platform.claude.com/cookbook has detailed implementations for the first five. Because the API is legacy, any of them built as a new integration should target the Usage and Cost Analytics API, which offers more grouping and filtering dimensions.

**The Claude Code request.** Call the cost endpoint of the Usage and Cost Analytics API with `products[]=claude_code&group_by[]=actor` to get one breakdown per user. If the requester wants cost by API key, replace `actor` with `api_key_id`. Should they also want productivity metrics, the Claude Code Analytics API supplies those together with per-user estimated costs.

**Call volume on the legacy API.** Sustained polling is supported at once per minute, so recurring jobs stay at that pace or slower. The finance export may call faster for the short time it spends downloading paginated data. The trend dashboard refreshes frequently and will read cached results.